A ski-resort group is moving its archive of exported Claude activity from a departing contractor to an in-house team. The files hold bare JSON, so nobody can say which request produced a row or whether a spreadsheet edit changed it along the way.

For chain of custody, records exported from the Claude Compliance API should be stored with four pieces of provenance metadata: the source endpoint, the query parameters, the run timestamp, and a content hash of each record. The first three explain where a record came from. The hash exposes later changes, and it is computed per record, not per file. This Python example uses SHA-256:

```python
import hashlib, json

def with_provenance(record, run_timestamp):
    body = json.dumps(record, sort_keys=True).encode()
    return {
        "record": record,
        "endpoint": "/v1/compliance/activities",
        "query": {"limit": 5000},
        "run_timestamp": run_timestamp,
        "content_hash": hashlib.sha256(body).hexdigest(),
    }
```